**No tool call, no charge. That's how code execution billing works, isn't it? We send a spreadsheet with every request just in case.**

Not when files are involved. For Claude API requests where code execution is billed by execution time, including files causes that time to be billed even if the code execution tool is never called. The reason is that the files are preloaded onto the container, the sandbox where code would run.

Sending a spreadsheet "just in case" therefore incurs execution time, which has a 5-minute minimum. Time-based billing applies when the request lacks `web_search_20260209` or `web_fetch_20260209` (or later versions). With one of those tools present, code execution is free beyond token costs.